Three limits shape who receives zero data retention (ZDR) when you pass it on to your customers for the Claude models your terms cover. First, the recipient has to be a business customer that qualifies, and some won't. Second, creating a user profile for a customer doesn't qualify it. Third, when a customer resells or otherwise serves Claude to customers of its own, nothing beyond its internal use can have ZDR. Together these make up the eligibility rules for end customers.